"Scope and posture", section 0 of the run1-toml Translation Rulebook in anthropics/code-migration-kit-with-claude-code, makes the port of Python's toml 0.10.2 to TypeScript structure-preserving. Each `.py` file becomes one `.ts` file with the same function and class boundaries and the same control flow. The rulebook puts it in one line: "You are translating, not improving." The first pass optimizes for behavioral fidelity rather than performance, so a translation known to be slow is marked `PERF(port):` and the agent moves on.